Losing a session's restrictions after a renderer switch was the behavior of older Claude Code releases. When a session had restrictions that couldn't be passed to a new process, `/tui` still triggered the restart, and the session that came back was running without them. This applied to versions earlier than v2.1.234. That release and later ones stop at the message `Cannot switch renderers in this session` and keep the original session intact.